**Q: Our Zoom pipeline is triggered by webhooks. My plan is to answer each webhook right away and do the real work in the background. Is that the recommended pattern?**

It is. The REST API preflight runbook in the partner-built Zoom plugin, which lives in Anthropic's knowledge-work-plugins repository, puts it as "Respond quickly and process asynchronously." Your handler replies promptly and the heavier processing happens separately.

The same check, "Confirm Webhook-Driven Workflows", has a second part that your plan doesn't mention yet. If a pipeline is event-driven, the runbook advises validating webhook signatures and validating retry behavior as well, so add both to your preflight before any deep debugging.